`"violation"`, `"categories"` and `"explanation"` are the three fields requested by Anthropic's binary (flag or don't flag) content moderation prompt for the Claude API. The first is a Boolean saying whether the message should be moderated, the second lists the violated categories, and the third is optional and appears only when there is a violation. The prompt closes with this text, shown as sent to Claude:

```text
Respond with ONLY a JSON object, using the format below:
{
"violation": <Boolean field denoting whether the message should be moderated>,
"categories": [Comma-separated list of violated categories],
"explanation": [Optional. Only include if there is a violation.]
}
Do not include markdown formatting or code fences in your response.
```